One small helper in a bakery franchise's operations assistant only cares whether a reference from `claude-opus-5-6` is of one particular kind. A full `switch` felt heavy for that, and the method name the developer guessed for search hits, `TryPickCitationSearchResultLocation`, was wrong.

Each entry of `TextBlock.Citations` in the Claude API C# SDK is a `TextCitation` union. Besides `switch (citation.Value)`, it offers five `TryPick` accessors, one per kind of location:

- `TryPickCitationCharLocation`, for plain text documents
- `TryPickCitationPageLocation`, for PDFs
- `TryPickCitationContentBlockLocation`, for custom content documents
- `TryPickCitationsSearchResultLocation`, for search_result blocks
- `TryPickCitationsWebSearchResultLocation`

The first three use the singular `Citation`. The two search-related names use the plural `Citations`, which is the letter the developer missed. The helper calls `TryPickCitationsSearchResultLocation` on each entry, iterating over `text.Citations ?? []` because the property is null for a block that cites nothing.